**Writing my first `anthropic_beta_claude_tag_slack_channel` block and I left `deletion_protection` out entirely. What value am I getting?**

Protection is on. The Anthropic Terraform provider enables `deletion_protection` by default on the Claude Tag channel resource, and that includes channels brought in by import. While the argument is `true`, the plan fails for anything that would destroy the resource: `terraform destroy`, deleting the resource block, or changing `slack`.

Two actions get past it: a `removed` block and `terraform state rm`. Both take the channel out of Terraform's management and keep it in Claude Tag. The Claude Tag API is in beta and available to Claude Enterprise organizations only.